A product planner at a software firm is drafting next year's roadmap. His team would like to keep everything inside their Azure environment, but today one feature they want is reachable only through the other hosting option. He asks whether that gap is meant to last.

Anthropic has said it is not meant to. When Claude became generally available in Microsoft Foundry, Anthropic stated that over time it aims to have feature and model parity between the hosted on Azure offering and the Anthropic-hosted one.

This is an aim for the future. At launch the two options differed: Anthropic recommended "hosted on Anthropic" for the full set of API features or a model not yet available on Azure, and "hosted on Azure" for running in the customer's Azure environment. The planner should base near-term work on that split.